Four different version numbers mark the same milestone across Anthropic's client libraries. Release 1.0.0 does it for TypeScript (`@anthropic-ai/sdk`) and PHP (`anthropic-ai/sdk`). Release 2.0.0 does it for Python (`anthropic`), the Ruby `anthropic` gem, the Go SDK and the `ant` CLI. Java's `com.anthropic:anthropic-java` reaches it at 3.0.0, and C#'s `Anthropic` package at 13.0.0. Each is the earliest release whose requests use Claude API version `2026-10-21`. Hold off on these upgrades for Amazon Bedrock calls to Claude models numbered 4.6 or lower, which cannot use that version.